**Q: Must I set up a second HTTP library next to the Anthropic Python SDK for API routes that it doesn't wrap? I'd hate to rebuild my retry settings.**

No second library is needed. The Anthropic Python SDK is typed for the documented Claude API, but the same client object also exposes HTTP verb methods, including `client.get` and `client.post`, for undocumented endpoints. Options that you configured on the client are respected on those calls, and retries are one of them. In this example, the `max_retries` value covers the direct `client.post` call too (`/foo` is a placeholder path):

```python
import httpx2
from anthropic import Anthropic

client = Anthropic(max_retries=5)

response = client.post(
    "/foo",
    cast_to=httpx2.Response,
    body={"my_param": True},
)
```